Suppose a developer rewrites the system prompt of a coding agent in Claude Managed Agents and wonders whether the earlier configuration was overwritten. It was not: the edit produced an additional version with its own number, and the previous version kept its contents. This behavior is per-version immutability of the agent object. It applies to any update that changes the agent, including one made from Go with the beta method `client.Beta.Agents.Update`.